Approval has just arrived for a managed-network provider that applied to Anthropic's Cyber Verification Program. Its QA lead assumes that the cost sheet and token limits worked out for the team's firewall-rule reviewer on Claude Fable 5.2 must now be redone for a different model.

They carry over. Claude Mythos 5.2 (`claude-mythos-5-2`) is the same model as Claude Fable 5.2, with identical capabilities, limits, per-token pricing and API behavior. What differs is access: only organizations verified through Anthropic's verification programs can use it. Platform availability and rate limits are separate matters to recheck.

The previous generation pairs up too. Claude Mythos 5.1, also limited to verified organizations, matches Claude Fable 5.1 with one exception: the API enforces its history-editing check, which rejects conversations whose earlier turns were changed, by default on the Claude API, Vertex and Foundry.